**I figured the Claude apps gateway always blocks a sign-in when the identity provider sends no email address. But our test gateway let one through. Bug?**

That's expected if the test gateway has no `allowed_email_domains` setting. The Claude apps gateway rejects a sign-in for a missing email only when `allowed_email_domains` is set, and it then logs:

```
token exchange failed request_id=<id>: id_token missing email claim
```

Without that setting, an id_token that lacks `email` is accepted and the gateway mints a session with no email. Two gateways using the same identity provider can therefore behave differently: the one with `allowed_email_domains` refuses the sign-in, and the one without it creates the session.